`cancel` followed by `archive` is the call order in the Python SDK for retiring a Claude Managed Agents dream that is still `pending` or `running`. A dream is a research-preview job on the Claude API that rebuilds a memory store from past sessions. The first call moves the dream to `canceled` immediately, which is a terminal state, and the second call then archives it:

```python
client.beta.dreams.cancel(dream.id)
client.beta.dreams.archive(dream.id)
```

Skipping the first line and archiving the active dream directly returns 400.